Two different answers from the readiness probe of a self-hosted Claude Managed Agents server point to two different settings. An answer of `not_ready` after a stop signal means the server is in its shutdown delay and is still serving; `server.shutdown_delay` sets the length, with a default of `0s` and a maximum of `5m`. An answer of `503` can mean that the inference provider is rejecting the server's credential. That behavior holds while `health.upstream_affects_readiness` stays at its default, `true`.